`system` and `tools` should be frozen for the whole session when code assembles the `messages` array for Claude Fable 5.2, and the history should only grow at the end. That keeps requests passing the prefix check, which returns a 400 error when thinking blocks come back after their preceding content changed. New instructions or tool changes travel in mid-conversation system messages, on platforms where those are available. To shrink context, use server-side compaction or context editing.